**I subclassed `BetaAbstractBrowserToolset20260801` on Playwright. Can one Python function police both `navigate` and what pages load?**

Yes. In the Python SDK's browser toolset (beta), have your URL policy and a Playwright route handler call the same `is_allowed()`. This version is an example, not production grade:

```python
import re
from urllib.parse import urlsplit

ALLOWED_HOSTS = ("example.com", "iana.org")
SCHEME_PREFIX = re.compile(r"[a-z][a-z0-9+.-]*:", re.IGNORECASE)


def is_allowed(url: str) -> bool:
    if url.lower() == "about:blank":
        return True
    with_scheme = url if SCHEME_PREFIX.match(url) else f"https://{url}"
    try:
        parts = urlsplit(with_scheme.replace("\\", "/"))
    except ValueError:
        return False
    host = parts.hostname or ""
    listed = any(host == name or host.endswith(f".{name}") for name in ALLOWED_HOSTS)
    return parts.scheme in ("http", "https") and listed


class MyBrowser(BetaAbstractBrowserToolset20260801):
    ...

    def _guard(self, route):
        if not is_allowed(route.request.url):
            return route.abort("blockedbyclient")
        route.continue_()
```

Register the method on the browser context with `context.route("**/*", self._guard)`. Refused requests are aborted with `"blockedbyclient"`, and the rest continue. The hook never sees WebSocket handshakes, service-worker requests or redirect hops, so block service workers and check the other two with a hook that does see them.